**How do I remove a single memory from a Managed Agents memory store in Python? Do I pass the path?**

You pass the memory's ID, not its path. In Claude Managed Agents, a memory store (public beta) is a workspace-scoped collection of small text files that persists across sessions, and each file, called a memory, has an ID that starts with `mem_`. Your own application code can delete one through the Python SDK by giving that ID together with the ID of the store that holds it:

```python
client.beta.memory_stores.memories.delete(mem.id, memory_store_id=store.id)
```

Here `mem` is a memory object you created, retrieved or listed earlier, and `store` is its memory store. The SDK adds the `agent-memory-2026-07-22` beta header to this call for you.